**We run Claude on Bedrock, Foundry, and Google Cloud. Anything cloud-specific for Claude Opus 5.6?**

Each of the three has its own step.

* **Amazon Bedrock:** Review the endpoint you call and the regional prefix you use.
* **Microsoft Foundry:** Create a deployment that is hosted on Anthropic.
* **Claude Models on Google Cloud (Google managed):** Call Claude Opus 5.6 through a global or multi-region endpoint. This step is for teams coming from Claude Opus 4.6, Claude Opus 4.5, or Claude Opus 4.1.

The Bedrock and Foundry steps hold for every starting model. Before any of them, verify that the platform offers Claude Opus 5.6.